"Does anything stop us from launching this in the spring?" a startup founder asks the one attorney on staff, about a new packaging process. The attorney has outside patent counsel booked for next month and wants to arrive prepared.

This is one of the situations the fto-triage skill in Anthropic's ip-legal plugin (from the claude-for-legal repository) is written for. FTO stands for freedom to operate. The skill's description names three uses: when a product, process or feature is being evaluated for blocking patents; when someone asks whether anything stops a launch; and to build a claim-chart first pass, an element-by-element comparison, against the most plausible patents before patent counsel review. The attorney's case fits all three. The result is preparation for the meeting with patent counsel, since the skill never concludes that a product is clear to launch.